**Briefing: spend limit controls for Claude Enterprise reach general availability**

*What changed.* Spend limits in the Claude Enterprise Admin API have moved from public beta to general availability. Admins of Claude Enterprise organizations can use the API to set member spend limits and to approve or deny members' requests for higher ones.

*Why an organization might use it.* Managing limits and increase requests through an API lets admins connect approval tools they already run. An organization with its own tool for reviewing requests can have the approve-or-deny decision carried out through the Admin API.

*Who can use it.* The API is available to Claude Enterprise organizations.

*What is needed first.* Access depends on an Admin API key that carries the spend limits scopes, and the organization's Primary Owner is the person who creates that key.

*What admins can change.* Besides ruling on increase requests, admins can set a per-user override, a limit that applies to a single member, and can clear it.